**Q: csharpier is complaining about a file in the Anthropic C# SDK that looks fine to me, and my editor also touched a bunch of things I didn't mean to change. What's going on and what should I do?**

Check the line endings first. In anthropics/anthropic-sdk-csharp, `.cs` files use CRLF, as set in `.editorconfig`, and the csharpier formatter flags files with LF endings. Such files occasionally arrive via codegen, and `./scripts/format` fixes them. The editor's incidental changes are what the repository's CLAUDE.md calls IDE churn: `.sln` header rewrites, added `this.` qualifiers, editor-specific `.gitignore` entries and whitespace-only diffs. Those are best reverted before committing.